While reviewing logs from a town council's live-streamed Zoom hearings, a contractor named Omar sees small messages from Zoom that carry no audio or text. His code ignores them, and he wonders whether it should.

It should not. These are heartbeats, also called keep alive requests, in RTMS, Zoom's flow for streaming live media to a server. The Zoom plugin for Claude lists responding to them as part of the stream's lifecycle: when the client receives a message with `msg_type` 12, it answers with a message with `msg_type` 13. The plugin's example handles this on the signaling WebSocket, inside a switch on `msg.msg_type`, and echoes back the request's timestamp:

```javascript
case 12:  // Keep alive request
  signalingWs.send(JSON.stringify({
    msg_type: 13,
    timestamp: msg.timestamp
  }));
  break;
```

Omar adds this case so that each heartbeat gets its reply for the length of the hearing.